An assistant turn in a Claude API conversation isn't limited to one block. It might hold multiple content blocks, as happens when tools are used, and multiple thinking blocks, as happens with interleaved thinking. This is relevant to thinking block clearing (`clear_thinking_20251015`), the beta context editing strategy that manages `thinking` blocks from earlier assistant turns, since a turn and a thinking block aren't necessarily one-to-one.